**Who can open the Claude Tag Configure page**

A channel's Configure page in Claude Tag is open to any full member of that channel who is signed in to the organization's Claude account. Both conditions apply: full membership in the channel and being signed in. Opening the page is not the same as being able to edit everything on it, because what a member can change depends on how the organization has set it up.